Building from the inside out makes the nested Go structs for a Claude Managed Agents cloud environment easier to follow. Limited-network settings go into `OfLimited`, that union becomes `Networking` of the cloud config, the cloud config goes into `OfCloud`, and the result fills `Config`. The finished parameters are passed to `client.Beta.Environments.New` in the Anthropic Go SDK.

```go
limited := &anthropic.BetaLimitedNetworkParams{
    AllowPackageManagers: anthropic.Bool(true),
    AllowMCPServers:      anthropic.Bool(true),
}
cloud := &anthropic.BetaCloudConfigParams{
    Networking: anthropic.BetaCloudConfigParamsNetworkingUnion{OfLimited: limited},
}
environment, err := client.Beta.Environments.New(ctx, anthropic.BetaEnvironmentNewParams{
    Name:   "my-dev-env",
    Config: anthropic.BetaEnvironmentNewParamsConfigUnion{OfCloud: cloud},
})
```